**Decision guide: which document answers your Claude Fable 5 question?**

Questions about Claude Fable 5, the legacy Fable model with the Claude API ID `claude-fable-5`, often land on the wrong document. These four cases each point to one place.

**"What instructions does Claude Fable 5 receive on claude.ai?"** Open the system prompts release notes in the Claude Platform documentation. They publish the system prompt that Claude Fable 5 uses on claude.ai and in the Claude apps.

**"Where are the safety evaluations for Claude Mythos 5?"** They are in the same system card as those for Claude Fable 5. A system card is the document that sets out safety evaluations and deployment decisions, and this one is written for the two models together. Claude Mythos 5 is the separate offering for defensive cybersecurity workflows, limited to organizations verified through Anthropic's verification programs.

**"What would batching or prompt caching change on my bill?"** Go to the Claude Platform Pricing page, which is the full price list and includes both batch discounts and caching rates. As a starting point, Claude Fable 5 charges $10 per million input tokens and $50 per million output tokens, and Batch API requests are half price. A cache read costs $1 per million tokens on Claude Fable 5, and that figure should not be carried over to other models.

**"What is the difference between a model ID, an alias and a pinned snapshot?"** The "Model IDs and versioning" page is the one that explains how all three work.